A visionOS interior design app has a settings panel with a model picker and a five-stop slider for how hard Claude should work. The developer assumed any stop would go with any model.

That assumption doesn't hold. Claude has five effort levels, `low`, `medium`, `high`, `xhigh` and `max`, but the level used must be one the selected model accepts. In Claude for Foundation Models, the beta Swift package for Apple's Foundation Models framework on the OS 27 betas, each `ClaudeModel` declares which of the five its model takes. Some models take no effort setting whatsoever.

The panel should therefore offer only the levels valid for the chosen model and hide the slider for models without effort. A valid pairing, Claude Opus 5.5 at `xhigh`, looks like this, with `auth` as the credential:

```swift
ClaudeLanguageModel(name: .opus5_5, auth: auth, fixedEffort: .xhigh)
```